# Questions and answers: refusals you see and refusals you don't

Platforms serving Claude to end customers on Claude Platform face two kinds of refusal around Enterprise Frontier Safeguards (EFS) and zero data retention (ZDR). One blocks requests, and the other can pass without an error.

**How is a customer with neither EFS nor ZDR normally served?**
The platform gives them a user profile if they lack one and does not mark it as eligible. Requests include the profile's ID and use the workspace without EFS. An ineligible customer is handled the same way.

**Why might Anthropic refuse those requests?**
Access Transparency is the setting to check. When it is on for the workspace without EFS, or for the entire organization, Anthropic can refuse the requests because the user profile isn't approved. Ask your Anthropic account team how to serve these customers before the first request goes out.

**Will a withdrawn ZDR approval also show up as failed requests?**
Not reliably. Anthropic can decline or withdraw ZDR for a customer whom you marked, while the workspace for ZDR traffic might keep serving them with no error. For that reason, track `programs.efs.status` (C#, Go: `Programs.Efs.Status`) on a schedule instead of waiting for a failure.

**Is polling the status enough?**
No. The status leaves out some refusals, so an instruction from Anthropic to stop ZDR is a trigger in its own right.

**What does stopping ZDR involve?**
The customer's requests for the models covered by your ZDR terms move to 30-day retention.